**Three ways an email-agent action can fail**

A one-click action in the Claude Agent SDK's email-agent demo (anthropics/claude-agent-sdk-demos, TypeScript) can go wrong at three points covered by its Actions Specification (v2). The requested template may not exist, the parameters may be missing or invalid against the template's schema, or the handler, the function that performs the work, may throw. Each failure has its own wording: `Template "..." not found`, `Invalid parameters: ...` and `Action failed: ...`. All three come back in the same shape, a result object that sets `success: false` and explains the problem in `message`:

```typescript
return {
  success: false,
  message: `Invalid parameters: ${validation.errors.join(", ")}`
};
```